To tell an activation problem from an engagement problem, the metrics-review skill in Anthropic's knowledge-work-plugins repository looks at how returning users thin out: the first shows as an early drop-off, the second as a steady decline. A line that flattens is the good case, a stable retained base. Evidence that product improvements are working comes from newer cohorts outlasting older ones, and further comparisons split users by activation behavior, like finishing onboarding or using a particular feature. The plots behind this analysis are retention curves drawn by cohort.